Fatima, who handles software purchasing, counts 400 people in the company Slack but only 60 Claude seats. She assumes that she must buy 340 more before everyone can ask Claude for help in a channel. The engineering director, meanwhile, would prefer that only certain staff use it.

With Claude Tag, which puts Claude in Slack on Team and Enterprise plans, Slack users don't each need a seat for channel work. By default, anyone in the Slack workspace paired with the Claude organization can tag `@Claude` in a channel. If the company wants a narrower audience, an Owner can restrict use to people who are in the Claude organization. On the Enterprise plan only, the Owner can limit it further to specific roles. One-to-one direct messages follow separate rules about seats.